**Q: I run an MCP gateway. Does the interceptors work overlap with other MCP groups I should follow?**

The MCP Interceptors Working Group names two related groups. The Gateways IG is the closer match for you: gateways are a key deployment model for interceptors, so the two groups need to coordinate on gateway-based interceptor patterns and on shared concerns around routing, policy, and observability. The other is the Transports WG. Interceptors, a proposed Model Context Protocol (MCP) primitive that validates or transforms context operations, act on MCP message flows, and how those messages are delivered depends on the transport. Coordination with the Transports WG therefore centers on transport-level interception points.